**Q: I usually crank my eval runner's parallelism as high as it will go so passes finish sooner. Any reason to change that now that I'm measuring how fast my Claude app responds?**

Yes. For latency optimization of a Claude-powered app, timed runs use a fixed concurrency, meaning a set number of requests in flight, instead of a maxed-out one. Choose the level before you start measuring and hold it for your timed runs, both for the baseline and for the configurations you compare against it. This rule belongs to latency work, and it wins over the habits of a regular eval hill-climb loop (change something, rerun the eval, repeat) whenever cutting latency is the goal.